**From typed text to something a model can use**

Before her clinic's front desk starts using Claude to draft appointment reminders, office manager Beatrix wants a one-minute account of what happens to typed words, simple enough to repeat at a staff meeting.

Two steps cover it. First, text sent to a large language model (LLM) becomes a series of tokens, which are chunks of text with numerical IDs. Second, tokens become embeddings: lists of numbers that score each token along many dimensions, so that similar tokens land near each other. An illustration:

```
text:        "Hi"
token:       [ 13347 ]
embedding:   [ 0.12, -0.48, 0.91, …, 0.07 ]
```

The ID only identifies the chunk. The information captured in embeddings plays a large part in how the model makes sense of its inputs and picks its outputs. Tokens are also the unit in which Claude usage is measured.